**What kinds of questions the Ontra MCP Server covers**

A fund accountant, Tomasz, has a scattered list for the afternoon: who owns a particular holding company, where it is registered, how it is classified for tax, and which contract a colleague mentioned on a call. He wonders whether one connection to his company's Ontra data can handle such different questions.

The Ontra MCP Server, offered as the Ontra plugin in the Claude marketplace, lets users query Ontra data from Claude and other AI tools. Its listing names seven subjects: legal entities, ownership structures, funds, people, agreements, tax classifications and jurisdictions, followed by "and more." Tomasz's list maps onto these. The owner falls under ownership structures, the place of registration under jurisdictions, the tax question under tax classifications, and the contract under agreements. He asks each question about his Ontra data from within Claude.